**Migration note: moving an agent from `limited` to `unrestricted` networking**

A Claude Managed Agents build agent has been running in a cloud environment with `limited` networking. Its web access was bounded by the environment's `allowed_hosts`. That arrangement had a cost: every host added so that `web_search` or `web_fetch` could reach it was opened to the sandbox too.

The team now plans to switch to `unrestricted` networking. After the switch, the environment stops limiting the two web tools, and a later move to a self-hosted environment would not limit them either. Any web boundary worth keeping has to move onto the tools, using `allowed_domains` or `blocked_domains` on their `configs` entries, which work in any environment.

**Step 1.** Before changing environments, give each web tool its own entry in the agent toolset:

```json
{
  "type": "agent_toolset_20260401",
  "default_config": { "permission_policy": { "type": "auto" } },
  "configs": [
    {
      "type": "web_search", "name": "web_search", "enabled": true,
      "allowed_domains": ["docs.example.com", "arxiv.org"],
      "user_location": { "type": "approximate", "country": "US", "timezone": "America/Los_Angeles" }
    },
    {
      "type": "web_fetch", "name": "web_fetch", "enabled": true,
      "blocked_domains": ["ads.example.com"],
      "max_content_tokens": 50000
    }
  ]
}
```

**Step 2.** Compare the result with the old boundary. Search stays confined to two listed domains, but the fetch entry only blocks one host. To reproduce a closed list for fetch, replace its `blocked_domains` with `allowed_domains`.

**Step 3.** If the edit is made in the Console, use the agent form's allow-list and block-list controls for the domains. Open the agent's Raw view to set `user_location` and `max_content_tokens`.